# Questions and Answers: What to Measure When Speeding Up a Claude API Agent

An eval, in the answers below, is the application's set of test tasks for checking quality.

**I prefetch tool results into the first user turn. Is the typical wait enough to report?**
No. Prefetching means running predictable tools before the first model call. The results add input tokens to the remaining calls, and the first call may think before producing output. Measure the slow tail along with the typical wait, and include time to first visible output if anyone is waiting for it.

**My job runs tasks concurrently with several items packed per request. What limits it now?**
Rate limits bound the finish time. Check quality for each item on the eval too, because a packed request gives the model different material to read.

**Should subagents use the same model and effort as the main agent?**
Decide that separately. Subagents are separate requests that handle independent subtasks, and their settings should match the subtask. Score the choice on the seconds, quality and cost of the entire task, not on how the subagent performs alone.

**Why does compaction affect latency?**
Compaction swaps older turns for a summary that the model writes on the server. Writing it is a generation, so in a long session the main lever is which turn waits for it.

**Can a session avoid that wait?**
With a token-threshold trigger, the request that passes the threshold has to write the summary before anything else. Where an on-demand form is available, a separate background request, sent while room remains, returns the summary without delaying any turn.

**What quality check goes with compaction?**
Test recall on the eval, since the model's view of the conversation has changed.